**Q: `poll_event` in Compliance API remote session messages: which fields?**

Five: `type`, `authority`, `event_kind`, `sender` and `sent_at`. You find them in the `delivery` object of an entry returned by the Claude Compliance API's Retrieve remote session messages endpoint, when `type` is `poll_event`.

`authority` is `human_other`, `human_principal`, `peer_agent`, `world_event` or null. It records how the session treats the event, and it does not say who sent it. `event_kind` is a string or null that names the kind of event delivered, for example `slack_message`.

```json
{
  "authority": "human_other",
  "event_kind": "slack_message",
  "sender": { "type": "slack_user", "user_id": "user_id" },
  "sent_at": "sent_at",
  "type": "poll_event"
}
```